**With the `auto` policy in Claude Managed Agents, does my app get a chance to sign off on calls that the server thinks are fine?**

It does not. `auto` is the permission policy under which the server evaluates each tool call. When the server determines that a call is safe, the call executes just as it would under `always_allow`, the policy that runs tools automatically, and it does so without reaching your client.

Custom tools differ because your application is what executes them. A custom tool's call does reach your client, as an `agent.custom_tool_use` event marked `allow`. You then run the tool and return a `user.custom_tool_result` event. For a tool whose calls a person must review before they run, use `always_ask`.